**Which Claude organizations can share plugins without changing settings**

Members of a Claude Team organization start out able to share plugins with named colleagues, and so do members of an Enterprise organization that left the setting untouched. HIPAA-ready organizations are the exception and begin with that ability disabled. Sending a plugin to a whole group, an Enterprise feature, is likewise disabled until an Owner or Primary Owner enables it. These are the defaults for the Skill sharing and Share with groups toggles, which control plugin sharing too.